**System prompt versus turn-scoped system message**

The system prompt and the turn-scoped system message are the two documented places to ask Claude for more progress updates, the short notes written between tool calls (beta on Claude Platform, on models such as Claude Fable 5.2 and Claude Sonnet 5.5). In the first approach, the request is written into the system prompt. In the second, the application counts tool-calling steps in which Claude said nothing and then sends the request as a turn-scoped system message, following the example "Reminding a quiet agent to send progress updates".